Claude Cowork handles ticket filing for Anthropic's sales team through a short routine. A team member copies in a customer Slack thread and asks Claude Cowork to summarize it, create the ticket, and post it to the finance-tickets channel after approval. Anthropic puts the time at thirty seconds versus three to five minutes. A sales teammate also used Claude Cowork to bulk-correct a field that was wrong across hundreds of Salesforce records.